# Worked example: placing the merge opt-in on a macOS fleet with a Claude apps gateway

An administrator manages Macs where people use Cowork and the Claude Desktop Code tab under a gateway `cli` policy. With client-side managed settings on the machine, both session types need `parentSettingsBehavior: "merge"`, which lets Claude Code merge the settings that Desktop passes at startup. Sessions signed in through `/login` get gateway policy without it.

**Step 1.** She deploys this snippet in `managed-settings.json`, and also sets the opt-in on the remote host used for Code tab sessions over SSH:

```json
{
  "forceLoginMethod": "gateway",
  "forceLoginGatewayUrl": "https://claude-gateway.internal.example.com",
  "parentSettingsBehavior": "merge"
}
```

**Step 2.** The Macs also carry a managed-preferences plist, which outranks the file, as an HKLM policy would on Windows. Claude Code takes `parentSettingsBehavior` from the selected managed settings source only, and adding any policy key to a source can make it the selected one. She copies all three keys into the plist instead of the opt-in alone.

**Step 3.** Some Macs sign in to the gateway, whose remote managed settings outrank both the plist and the file. For them she also sets `parentSettingsBehavior` in the gateway policy's `cli` block. A policy written under `code` would carry it in that block.

**Step 4.** On a Mac that runs only Claude Desktop, she calls the Agent SDK's `resolveSettings()`, finds the `managed` entry in `sources`, and reads `policyOrigin`. It reports `plist`, out of the possible values `plist`, `hklm`, and `file`. The plist is therefore the source that must hold the snippet, and it does.